Thirty seconds is the longest that a `claude -p` run or an SDK run of Claude Code will hold at exit for work that a mod has registered. Mods are plugin extensions that talk to Claude Code through `$` calls, and the call that registers such work arrived in version 2.1.333. Its name is `$.session.waitUntil`.